**Can I leave `initial_events` empty on a deployment?**

*My agent already knows its job. For a Claude Managed Agents scheduled deployment, can I skip the kickoff message and let the schedule start it?*

No. In this beta feature, `initial_events` is the list of events that kicks off every scheduled run, and it must contain at least one starting event. Two event types count: a `user.message` or a `user.define_outcome`. Either one satisfies the requirement. A short message is enough, as in this Python argument to `client.beta.deployments.create`:

```python
initial_events=[
    {
        "type": "user.message",
        "content": [{"type": "text", "text": "Run the weekly compliance scan."}],
    },
],
```

When the run exists to produce a single deliverable, start with `user.define_outcome` plus a rubric instead.